An interior design studio has a TypeScript assistant on `claude-opus-5-6` that renders a room mockup and drafts a furniture list. Rendering is slow, and the developer wants Claude to work on the list in the meantime. Right now everything stalls until the image comes back.

The stall comes from the SDK's tool runner, a beta helper that runs tools when Claude calls them and manages the conversation. Under the tool runner, Claude waits for the result of every tool. The feature that lets Claude carry on during a slow tool is async tools, part of the Messages API, and the tool runner doesn't support it.

To get overlapping work, the developer has to drop the runner for this flow and write the agentic loop (the cycle of requests, tool calls and tool results) by hand as an async tool loop.